How an application maintains its conversation history decides whether it can skip re-sending that history to the Claude API. An agent that adds each new turn to the end, leaves earlier turns untouched and makes many calls is a good candidate. One that reconstructs the history gains nothing. The feature with this append-only fit is the message thread, in which calls after the first send only what is new.